Ahead of a meeting with the head of HR, an employment counsel at a retail chain wants to see only the employment disputes, and later only those nobody has touched in a month.

In the litigation-legal plugin from Anthropic's claude-for-legal repository, `/portfolio-status` covers active matters by default, excluding anything with `status: closed`. Five flags change the scope:

- `--all` includes closed matters.
- `--risk=high` (or `critical`, `medium`, `low`) filters by risk band.
- `--stale` keeps only matters whose `last_updated` is more than 30 days old.
- `--type=employment` filters by matter type.
- `--owner=[name]` filters by business, HR or comms owner.

For the meeting she runs:

```
/portfolio-status --type=employment
```

To find neglected matters she uses `/portfolio-status --stale`. At year end, when she wants closed cases counted too, `--all` brings them back and adds the "Closed (ytd)" line, which appears only with that flag.